Members of a parenting forum keep posting screenshots that show two nearly identical comments, one removed and one left up. The forum's rulebook is long and full of exceptions, and each volunteer reads it a little differently. People have started to accuse the site of playing favorites.

When a product needs consistent policy decisions, Claude is a good choice for content moderation. Its advanced reasoning capabilities let it interpret complex moderation guidelines and apply them uniformly. That consistency helps ensure that all content is treated fairly, and it lowers the risk of inconsistent or biased decisions, which can undermine user trust.

The forum's developer begins by writing examples of comments that should be flagged and comments that should not, with the disputed pairs included as edge cases. From those examples comes a well-defined list of moderation categories, which goes into a prompt describing the forum's moderation needs to Claude.